A student building her first Asana integration fetches a task and tries to print its name from the top of the JSON reply. Nothing is there, and she can't tell whether the call worked.

The Asana REST API wraps everything in a `data` envelope. The asana-api skill's reference in Anthropic's claude-tag-plugins repository lays out the three shapes. Reads return `{"data": ...}`. Writes send `{"data": {...}}` and return the result under `data`. Errors return `{"errors": [{"message","help","phrase"}]}` with no `data` at all.

Her task's name therefore sits one level down, inside `.data`. The rule is to read `.data` or check `.errors`, and never to read the top level. The wrapper applies to what she sends as well. Completing a task with `PUT /tasks/{task_gid}` uses this body:

```json
{"data":{"completed":true}}
```